**`inline-tools-2026-09-15` versus `mid-conversation-tool-changes-2026-07-01`**

Either of these beta headers turns on mid-conversation tool changes, the Claude API beta for adding and removing tools between turns, and one of them is required.

- `inline-tools-2026-09-15` accepts tools by value (a full definition) or by reference (a name pointing to a declared tool).
- `mid-conversation-tool-changes-2026-07-01` accepts tools by reference only.

On Bedrock Mantle and Vertex there is no choice to make, because `mid-conversation-tool-changes-2026-07-01` is the only one offered there.